**When containers are not your habit**

A physics graduate student, Hana, wants to try several third-party Model Context Protocol (MCP) servers on her laptop. She has never written a container configuration and wonders whether she must learn Docker before she can keep those programs away from her files.

She has other routes. Containers are the baseline for isolating a local MCP server, but two alternatives exist: a lightweight virtual machine dedicated to development work, or the process-sandboxing facilities of her operating system. Some MCP-focused runtimes and client integrations will also wrap servers in containers for her.

The pattern matters more than the tool. A local MCP server otherwise runs as an ordinary process with all the access of her user account, so Hana can pick whichever of these options she will actually use to separate it from that access.